A freelance developer named Tobias has been asked to prototype an app that finds places, plans trips, reflects road conditions and draws maps. He would rather reach all four capabilities through one component than wire up each separately.

The TomTom Maps MCP Server, offered as the TomTom Maps plugin in the Claude marketplace, is aimed at this kind of geospatial development, meaning software work built on location data. According to its marketplace listing, the server simplifies that work by providing access to TomTom's location services, including search, routing, traffic and dynamic map rendering. The listing also says the server comes "with native modules bundled". Those are the listing's own claims. Tobias can get the plugin with the "Add to Claude" link at claude.com/marketplace/plugins/tomtom-maps.